# Decision guide: should you run Opus 5.5 in fast mode?

Fast mode on the Claude API runs Opus 5.5 with a faster inference configuration. It delivers up to 2.5 times the output tokens per second (OTPS, the rate at which the response is generated) and costs two times the standard price.

**Why it differs from the other model levers.** Lowering effort or moving to a smaller model lowers your application's intelligence ceiling, meaning the hardest problem it can still handle. Such a configuration may pass every task in your eval and then fail a harder request that arrives later, which is why those changes belong after the optimizations that leave the model alone. Fast mode is the exception, since it serves the same Opus 5.5.

**What was measured.** In the Claude Cookbook's latency eval of November 2, 2026, fast mode cut median (p50) and 90th-percentile (p90) latency by 53% to 59% at every effort level tested. Accuracy did not change significantly, and cost per task roughly doubled.

| Effort | p50, standard → fast | $ per task, standard → fast |
|---|---|---|
| high | 6.6s → 2.9s | $0.0399 → $0.0804 |
| medium | 6.2s → 2.8s | $0.0377 → $0.0766 |
| low | 5.3s → 2.5s | $0.0348 → $0.0699 |

**Choose fast mode when both conditions hold:**

1. The seconds saved are worth twice the standard price.
2. The task needs Opus-5.5-level intelligence.

**Be cautious when** your tasks consist of many short calls. Fast mode's gain is mostly in OTPS rather than time to first token (TTFT, the wait before any response appears), so it might not be worth the price for that pattern. Latency also varies with service conditions, so your measurements may differ from these.